# Choosing a mouse action in the beta Messages API's computer toolset

The computer toolset in the Claude API's beta Messages reference splits mouse work into separate actions, each with its own input type. The questions below lead to the matching action.

**Is the goal a click with the left button?** The action is `left_click`, carried in a `BetaComputerLeftClickToolUseBlock` whose input is `BetaComputerLeftClickInput`. With an (x, y) pixel coordinate, the click lands at that point; with `coordinate` left out, it lands where the cursor currently is.

**Does the task call for the middle button?** Choose `middle_click`. Its input, `BetaComputerMiddleClickInput`, follows the same rule: the specified pixel coordinate is used if there is one, and the current cursor position if `coordinate` is omitted.

**Does it call for the right button?** Choose `right_click`, whose input is `BetaComputerRightClickInput`. Here too an omitted `coordinate` means the current cursor position.

**Should the left button go down and stay down?** The `left_mouse_down` action, with input `BetaComputerLeftMouseDownInput`, presses and holds the left button at the current cursor position. Its counterpart is `left_mouse_up`, with input `BetaComputerLeftMouseUpInput`, which releases the left button.

**Should the cursor only hover over something?** That is the job of `mouse_move`, whose input `BetaComputerMouseMoveInput` moves the cursor to a specified (x, y) pixel coordinate. The reference attaches a restriction to it: "Use this ONLY to hover without clicking; otherwise use a click action directly." A task that ends in a click therefore calls for `left_click`, `middle_click` or `right_click` itself, each of which accepts the target coordinate.